Having been sold one-size-fits-all software before, a chief operating officer in food manufacturing wants to hear from a customer, in that customer's own words, whether an industrial AI vendor adapted to the business.

One such account comes from Badri Narasimhan, Chief Technology & Business Growth Officer for William Grant & Sons, whose distilleries produce Grant's whisky and Hendrick's gin. His company uses Resolve, the AI assistant that IFS Nexus Black built on Claude, at a distillery on Scotland's west coast. In Anthropic's customer story on IFS Nexus Black, Narasimhan said: "IFS Nexus Black understood our industry—they weren't trying to apply something generic." He added: "It's been innovation that's practical, fast, and connected to results, not theory." The remarks are one customer executive's assessment, and they address the officer's worry directly, since Narasimhan contrasts the work with a generic approach.